For Canva work on briefs, brand kits, social assets, ads, presentations, templates, accessibility or export, the Claude marketplace lists a plugin that offers twelve workflows across those areas. The listing describes the twelve as independent of one another. Automations.app is the developer that made it, and the plugin's full name in the marketplace is Canva Design Skills - Automations.app.